**I'm pretty new to Zoom Apps and I'm building a talk-show layout with the Layers API. My understanding is that one person decides where everyone's video goes and the app passes that along to the other people in the meeting. Have I got that right?**

Yes, that matches the approach in the Zoom plugin's immersive-mode example, found under `partner-built/zoom-plugin` in anthropics/knowledge-work-plugins. Immersive mode lets a Zoom app take over the meeting video area with a custom layout. For multi-participant sync, the host controls that layout. When it changes, the host broadcasts the change with Socket.io, and the message travels to all participants through your app's own backend. Each participant then applies the layout it receives.